An agent may have newer versions while a developer still wants a new session to run version 1. In Claude Managed Agents (beta), a plain agent ID string would select the latest version, so exact control requires naming the version, which also makes independently staged rollouts possible. The solution is to pin the session through the object form of `agent`, shown here in Python (Amazon Bedrock requires changes to most session samples):

```python
pinned_session = client.beta.sessions.create(
    agent={"type": "agent", "id": agent.id, "version": 1},
    environment_id=environment.id,
)
```